**I route Claude user profile webhook payloads on the top-level `type`, and my sample never matches a case. Which field names the event?**

Route on `data.type`. The top-level `type` is just `event`. This sample comes from organization webhooks, a beta on the Claude API (header `webhooks-2026-10-07`):

```json
{
  "type": "event",
  "id": "whe_4f2a9c1e7b3d5a8f0e6c2b9d1a7f3e5c",
  "created_at": "2026-10-15T17:02:41Z",
  "data": {
    "type": "user_profile.enforcement_action_opened",
    "id": "uprof_011CZkZCu8hGbp5mYRQgUmz9",
    "enforcement_action_id": "enac_011CZkZEq4TnWb7xLfRgPm2v",
    "organization_id": "org_011CZkZBj9RsYd3wNcHvKq6t"
  }
}
```

Inside `data`, `id` identifies the user profile and `enforcement_action_id` identifies the enforcement action, a restriction or ban. Delivery of user profile events isn't live, so Anthropic doesn't send them, but you can build your handler from this format.